A session budget behaves as a soft limit for dynamic workflow runs (beta) in self-hosted Claude Managed Agents. When the session reaches it, every agent that is running still finishes its current model request. A run, which is an agent-written script that starts many agents, can therefore spend several times a small budget. You get a smaller overrun by letting fewer agents work at once.